**Product wants "p90 under 10 s" for our Claude API feature. Can I time a few tasks and report the average?**

An average answers a different question. The target names the percentile, p90 or the 90th percentile, and the threshold, 10 seconds, so take the metric and percentile from its wording. Then check that your data can show that percentile: the measurement has to include enough tasks for a p90 to be visible in it. Start with the changes that move that number, and state plainly whether each result meets the target. Given a target like this, `/claude-api latency-optimize` works the same way, and once a result meets it, the choice to go further is yours.